Two exported records that appear to cover one conversation are not necessarily copies. If one came from the Compliance API chat endpoints and the other from the remote session endpoints, the chat may have carried on in the cloud session, and either side may contain material the other lacks. A Claude Enterprise pipeline exporting Claude in Chrome side panel conversations should therefore not drop a chat or a remote session on the grounds that it duplicates the other.